**I'm setting up my first custom role in Claude Enterprise. What do the access levels on the Permissions tab mean, and can I allow just one setting inside an area?**

The Permissions tab controls admin permissions, meaning access to administrative areas such as Billing or Privacy. You set each area to a level:

- **No access:** the area doesn't appear in the member's organization settings.
- **Can view:** read-only access. Analytics is the exception, since it has no "Can manage" level and its "Can view" isn't read-only.
- **Can manage:** full read and write access, with view access included.

As for a single setting, no. Within an area you grant all of View or all of Manage, and you can't pick out individual pages or settings to allow or block. These levels apply only to members whose role is set to "Custom."